**Finding where a flat rate beats per-employee pricing**

A growing company comparing a flat-rate offer with a per-employee offer wants to know the headcount at which the flat rate becomes cheaper. Answering that takes figures from both proposals and a projection across team sizes. A user can ask Claude for this after uploading the proposals, requesting the breakeven point and a chart of total cost while scaling from 20 to 50 employees. Claude extracts the relevant data and builds the financial model.